**Is there extra work for a cache-friendly client?**

No added cost falls on a client that, for the sake of prompt caching, already leaves its sent `system` prompt, `tools` and messages alone and only appends. Such a client follows almost exactly the rule that protects earlier reasoning on Claude Fable 5.1, Sonnet 5.5+ and the other models with this behavior: never modify what the Claude API has already received, and watch for indirect modifications too. That protection of `thinking` blocks across turns is preserved thinking.